Quora Ads Optimizer - Automations.app appears in the Claude marketplace in two categories, Marketing and APIs. Its developer tier is Verified. In the marketplace, that tier is given to plugins that come from developers whose identity Anthropic has verified, and the developer in this case is Automations.app, the maker of the plugin.